**Keeping setup questions on one screen**

A user going through setup should be able to answer each turn without scrolling, and questions that spill past one screen are too many. To hold to that, Claude is told to ask no more than 2-3 answerable prompts per turn and to count every subpart as its own prompt. One question carrying 5 subparts therefore adds up to 5. Structured tap-through questions are favored where they are possible. These pacing limits come from the cold-start-interview skill of the litigation-legal plugin in the anthropics/claude-for-legal repository on GitHub.